Noelle's crawler opens a connection to every remote Model Context Protocol (MCP) server it finds, just to learn whether the two sides speak a common protocol version. Many attempts are wasted, and she wants a cheaper first check.

MCP Server Cards provide one. Under SEP-2127 (created 2026-01-21), a card is a static metadata document that describes a remote server without requiring a connection, and its `supportedProtocolVersions` field lets a client determine whether it can attempt a connection. Noelle reads the field, compares it with the versions her client implements, and connects where they overlap.

Some limits apply. Cards are optional, so some servers publish none. The field says nothing about capabilities or extensions, which come from live negotiation. If the card disagrees with the live `server/discover` RPC, clients should prefer the live values.